**Declaring "no key on purpose" in TypeScript v1**

*A sidecar proxy attaches our credential, so the Node app holds none. On v0 of `@anthropic-ai/sdk` either null header worked. Which one should I keep for v1?*

Keep `Authorization: null`. A client that has no credential of its own, because a proxy adds it on the way to the Claude API, says so through `defaultHeaders`. The Anthropic TypeScript SDK v0 took either `"X-Api-Key": null` or `Authorization: null` for this. v1, the release for API version `2026-10-21`, accepts only the second:

```typescript
const client = new Anthropic({
  defaultHeaders: { Authorization: null }
});
```

Search your code for `"X-Api-Key": null` and replace it during the upgrade. `Authorization` is the header in which v1 sends an API key.